Tomás tests mobile software for a chain of fitness studios, and its iPhone app streams classes through embedded Zoom meetings. A developer has just moved to a newer release of Zoom's library, and Tomás needs to know what belongs on his test list.

Two checks come from the iOS versioning and compatibility reference in the Zoom plugin, a partner-built Claude plugin in Anthropic's knowledge-work-plugins repository. First, on upgrades of the Zoom iOS Meeting SDK, re-verify category and protocol method availability, confirming that the methods the app calls still exist in the new release. Second, re-test background and audio interruption flows, such as the app moving to the background or its audio being interrupted during a meeting.

The reference asks for the second check on every upgrade, so Tomás makes it a permanent item and asks the developer to confirm the methods.